**Q: My build file has `anthropic-java` at 3.24.0, and a colleague added `anthropic-java-foundry` with a different version number. Does the mismatch matter, or could we drop one of them?**

Fix the mismatch and keep both. With the Anthropic Java SDK, a cloud platform artifact such as `anthropic-java-foundry` is a second dependency that sits alongside `anthropic-java`. It isn't a substitute for it. The two must also carry the same version, so with `anthropic-java` at `3.24.0`, set `anthropic-java-foundry` to `3.24.0` as well.

The rule is identical for the other platform artifacts: `anthropic-java-vertex`, `anthropic-java-bedrock`, `anthropic-java-aws` and `anthropic-java-google-cloud`, the last of which is in beta. Whenever you change the version of one dependency in the pair, change the other in the same edit.